# How to limit Claude Tag to certain roles on an Enterprise plan

Claude Tag is Claude working inside a connected Slack workspace. By default, anyone in that workspace can use it, even without a Claude account. Narrowing access by role is possible only on the Enterprise plan. A Team plan has no role-level control, and its one available restriction is the **Restrict to your organization** toggle.

The setup touches three console pages:

1. Open **Claude's access > Channels > Slack**, go to the **Advanced** tab, and under **Access** turn on **Restrict to roles with Claude Tag access**. Changing this toggle takes an Owner of the Claude organization.
2. At `claude.ai/admin-settings/groups`, create groups and add the members who belong in each.
3. At `claude.ai/admin-settings/roles`, create a custom role, set its **Claude Tag in Slack** capability on or off, and pick the groups that hold the role in the role editor.

Step 1 cannot be skipped. The capability does nothing until the toggle is on, so with the toggle off every member can use Claude Tag, whatever their role says.

Before deciding who is blocked, check two more rules. First, all built-in roles, among them User, Owner, and Primary owner, carry **Claude Tag in Slack** automatically. The only members the restriction blocks are those on a custom role without the capability. Second, one grant is enough: someone who belongs to several groups keeps access as long as any of their roles includes the capability. To exclude a person, confirm that none of the roles they hold grants it.